Before a Model Context Protocol (MCP) server closes a subscription's stream, it **SHOULD** send a result that marks the closure as graceful. The proposal SEP-2575 ("Make MCP Stateless") had said that subscriptions lack a natural completion result, but PR #2953 replaced that statement once the SEP was already Final. What the PR defined was a `subscriptions/listen` result for graceful closure initiated by the server. Where the historical SEP text and the current specification differ, follow the specification.